A junior developer is extending a server that opens pull requests for an agent. He plans to let the agent say which repository to target, and to print every request in full to ease debugging. Both ideas break design rules of the Sentry autofix quickstart in anthropics/claude-quickstarts, built on Claude Managed Agents. First, host-side tools, the ones the server answers itself, decide the repository, the base branch and the issue link, and never take them from tool input. For `open_pull_request` the agent supplies `{branch, title, body}`, while the host uses its own token, chooses the repository and base, and writes `Fixes SHOP-1A`. Second, the host logs tool names and never tool inputs, because those inputs are derived from production error data.